**Sorting Claude's tools for a staffing estimate**

*I'm estimating engineering effort for a Claude API project. For each tool, how do I tell what my team has to build?*

Ask two questions: who writes the schema, and who runs the code? Claude Platform tools fall into three groups on those answers.

1. **Your own tools.** You write the schema, and your application runs each call.
2. **Anthropic-schema client tools**, such as bash and text editor. Anthropic publishes the schema, but your application still runs each call and returns the `tool_result`.
3. **Server tools**, such as web search and code execution. They run on Anthropic's infrastructure, with no handler code in your application.

Budget schema and handler work for the first group, handler work for the second, and no handler for the third.